**Q: My reading of the contributor agreement for anthropics/claude-code-playground is that it's a license and I keep ownership of what I write. Correct?**

Correct. In the claude-code-playground Individual Contributor License Agreement (CLA) v2.2, the contributor reserves "all right, title, and interest" in and to their contributions. The one exception is the license that the agreement grants, which goes to Anthropic, PBC and to recipients of software that Anthropic, PBC distributes. That grant consists of a copyright license in section 2 and a patent license in section 3. Everything outside those licenses remains reserved to you as the contributor.